**Three limits on `web_fetch`**

`web_fetch` returns fetched web content in the Claude Messages API response and has three data-handling limits. First, no version is HIPAA eligible. Second, `web_fetch_20260209` and later use dynamic filtering by default, which takes them out of Legacy zero data retention (ZDR) and Enterprise Frontier Safeguards ZDR (beta) until the tool includes this field:

```json
"allowed_callers": ["direct"]
```

Third, website publishers might retain request data, such as fetched URLs and request metadata, under policies of their own.